Starting a Python worker for a self-hosted sandbox in Claude Managed Agents (beta) begins with two values from the process environment: an environment ID and an environment key. The ID is used once, by the worker. The key is used twice, first to build the client and again by the worker, under the argument names `auth_token` and `environment_key`. A working directory and a tools factory, which includes your custom tool `get_order_status`, complete the `EnvironmentWorker` call:

```python
async def main() -> None:
    environment_key = os.environ["ANTHROPIC_ENVIRONMENT_KEY"]
    environment_id = os.environ["ANTHROPIC_ENVIRONMENT_ID"]
    async with AsyncAnthropic(auth_token=environment_key) as client:
        await EnvironmentWorker(
            client,
            environment_id=environment_id,
            environment_key=environment_key,
            workdir="/workspace",
            tools=lambda env: [*beta_agent_toolset_20260401(env), get_order_status],
        ).run()
```